A small script generates deployment config for a costume rental shop's inventory agent. It collects the tool server addresses in an array and dumps them to YAML. The proxy reads the result and exits immediately:

```
cannot unmarshal !!seq into map[string]string
```

This proxy belongs to an MCP tunnel, which Claude Platform offers in research preview. The error says that `routes` arrived as a YAML list, while the proxy requires a map in which each key is a name and each value is a URL. The script should emit key-value pairs in the form `routes: { name: http://host:port }`. Written in block style with one server, the map looks like this:

```yaml
routes:
  mcp: http://your-mcp-server:8080
```

No entry under `routes` should begin with a list dash.